**Q: What's the point of the Schwab Advisor Services connector for Claude? I already have Schwab Advisor Center.**

The difference is in how an advisor gets to the information. According to the connector's listing in the Claude marketplace, advisors can ask questions in plain language instead of navigating multiple screens or reviewing accounts one at a time. The listing names three jobs that it says become easier: finding answers, preparing for client conversations, and staying on top of business activity. The data itself is information available through Schwab Advisor Center, reached on a read-only basis. The listing also cautions that AI-generated outputs may be inaccurate or incomplete, so the advisor still has to review and verify them.